A home-made watchdog in a PHP screenwriting assistant checks the clock between pieces of streamed dialogue, hoping to notice when Claude's output has gone quiet mid-scene. The developer wrote it because the existing timeout never fires once text has begun to flow.

That is expected: on `createStream()` in the Claude API PHP SDK, the timeout limits only the wait for the response to start. A stall in the middle of a stream is limited by also setting `'read_timeout'` on the Guzzle client given as `'streamingTransporter'` in `requestOptions:`.

```php
use GuzzleHttp\Client as GuzzleClient;

$requestOptions = [
    'streamingTransporter' => new GuzzleClient([
        'timeout' => 5.0,
        'stream' => true,
        'read_timeout' => 10.0,
    ]),
];
```

Error handling needs a look as well. The error from a mid-stream stall comes from the HTTP client, so code that catches only the SDK's own exceptions isn't written for it.